In one week, a company lawyer handling an employment suit receives a scheduling order, sends documents to the other side, and learns of an email that changes the facts. She needs to decide how to classify each one when logging it.

The `matter-update` skill in the litigation-legal plugin of anthropics/claude-for-legal defines three event types that cover these. Procedural events are a motion filed or received, an order issued, a hearing held or a deadline set. Discovery events are a production made or received, depositions taken or a subpoena served. Substantive events are new facts, a key document surfacing or a ruling on the merits. Her scheduling order is Procedural, the document production is Discovery, and the newly surfaced email is Substantive. Claude offers these categories, among seven in total, when it prompts for the event type.